**Catching silent failures in a TRES export**

A TRES Finance export can fail without an obvious error, so one step of the export procedure checks, by polling for the report's exact name, that a report row really exists. That check is Step 1c. Before it come clarifying report type, date range and currency (Step 0), triggering the export via the MCP `execute` tool (Step 1) and, for reports missing from the tables, deriving them from the schema (Step 1b). After it come polling until status == DONE (Step 2) and optionally downloading and analyzing the file (Step 3). This sequence is the workflow of the tres-report-create skill in the TRES Finance Claude Code plugin.